**Q: Wasn't SuperLawyer's speedup a trade-off, where Law&Company gave up some accuracy to get faster answers?**

Anthropic's case study on Law&Company reports otherwise. It says that recent improvements to SuperLawyer, the company's AI legal assistant for South Korean lawyers, reduced response times by over 40% while maintaining high accuracy. Adopting Claude 3.5 Sonnet was one of those improvements. The case study attributes the gain to the improvements together, with Claude 3.5 Sonnet named among them, rather than to the model change alone. It adds that the upgrade let Law&Company better serve its rapidly growing user base.